Trying a task in Claude Code and then sending it through the Messages API raises a fair question about whether the model starts from the same setting in both. For Claude Opus 4.8, as launched on May 28, 2026, one setting had a single default everywhere: `high`, applied across all surfaces whenever no other value was chosen. That setting is the effort parameter.